`X-Api-Key` can still be set as a default header when a gateway takes a token and the Claude API behind it takes a key. The token becomes the client's one credential, and the key is added by hand. The gateway must then remove its `Authorization` header before forwarding, because the Claude API expects one credential for each request. In Python SDK v2:

```python
client = Anthropic(auth_token=token, default_headers={"X-Api-Key": key})
```

TypeScript SDK v1 uses `authToken` and `defaultHeaders`.